**I've subscribed to Claude Max on the web for a while, and my partner bought me a Max gift subscription. I'd heard that gifts just turn into credit for Max people. Is that what happens here?**

Conversion to account credit happens when a web Max subscriber redeems a lower-tier gift. If the gift is for the same Max tier you have or a higher one, your Max subscription is extended or upgraded accordingly. Compare the tier of the gift with your current Max tier to see which case you're in. These outcomes apply to Claude Max subscribers who subscribe on the web; an active subscription through the iOS App Store or Google Play Store has to end before a gift can be redeemed.